On the Claude API, the List Skills endpoint reports Agent Skills from both sources: the pre-built ones that Anthropic maintains and the custom ones that a developer uploaded. Agent Skills are folders of instructions, scripts, and resources that extend Claude. To narrow the results by where a Skill comes from, pass the endpoint's `source` parameter, which acts as a filter.